**I assumed Steno had never looked at AI until it built Transcript Genius on Claude. True?**

No. Anthropic's case study says that Steno, a legal support services company, had explored AI solutions in the past. The obstacle was length: at first, legal transcripts were too long for the available large language models (LLMs) to handle. That changed once Claude's 200K context window hit the market. At that point the Steno team knew it had the tools it needed to realize its product vision. Steno chose Claude 3 Opus to drive the result, its AI-powered transcript analysis platform Transcript Genius.